**On-call notes: four situations on Claude Models on Google Cloud (Google managed)**

These notes cover services that call Claude through Google Cloud's Agent Platform on the Google-managed offering.

**Calls fail right after someone changes the model to `claude-opus-5-6`.** Read the status and message. A 403 that contains `requires data sharing` means data sharing is not yet on for Claude Opus 5.6. Projects approved to use the model with zero data retention are exempt from this. Before anyone enables the setting, make sure they know that it gives Anthropic access to prompts to that model and its responses.

**Data sharing can't be established in a protected project.** Find out whether VPC Service Controls covers the project, because it blocks data sharing by default. The fix is a support case with Google Cloud asking to allow data sharing.

**A request full of images or large documents runs into a limit, though its token count looks modest.** Measure the payload in bytes. Agent Platform accepts up to 30 MB per request, and such requests might get there before the token limit. If the payload is small enough, compare the token count with the model's context window. Claude 4.6 and later models and Claude Mythos Preview have 1M tokens on this offering, while the remaining Claude models have 200k.

**The code relies on the `fallbacks` parameter.** That parameter drives server-side fallback, which the Google-managed offering doesn't support. Remove the dependency and adopt the client-side fallback pattern.